People need a strong reason to leave a familiar tool, and one presentation startup had a product that users liked without giving them that reason. Its co-founder Jon Noronha said it "was missing that really strong hook," and he called the stage "in between product-market fit." The missing hook turned out to be generative AI: in 2022, image generators and large language models became widely available and changed the team's direction. The startup was Gamma, the subject of an Anthropic customer story.